**Interpreting a 400 or 403 when deleting a Plugin**

When a request to delete a Plugin in a Claude Enterprise organization fails, the field to inspect in the response body is `error.details.error_code`. With HTTP status 403 it may contain `sandbox_egress_restricted`. With HTTP status 400 it may contain `cmek_key_disabled`. These two codes do not cover every failure, since the general HTTP errors remain possible too. Both are listed errors of the Plugins API endpoint `DELETE /v1/organizations/plugins/{plugin_id}`, named Delete Plugin.